`design_systems_migration_stop_requested` is a Compliance API activity type meaning that a member asked to stop a migration of Claude Design projects to claude.ai artifacts before it ended. From then on, the migration starts publishing no further projects. It does not interrupt any project that it is already publishing. Only an accepted request is recorded in `GET /v1/compliance/activities`, and each migration has at most one such activity.